Edwin Lopez builds a web application with a login system and a database, and he asks whether an automated pull request reviewer would catch the mistakes he fears most there. According to its README, the claude-code-security-review GitHub Action covers them in several categories.

Under injection, it lists SQL, command, LDAP, XPath and NoSQL injection, along with XXE. For authentication and authorization, it names broken authentication, privilege escalation, insecure direct object references, bypass logic and session flaws. Data exposure includes hardcoded secrets, logging of sensitive data, information disclosure and PII handling violations. Cryptographic issues span weak algorithms, improper key management and insecure random number generation. Input validation covers missing validation, improper sanitization and buffer overflows. Edwin's worries about a bad query or a committed password fall under the first and third groups.